**`configs` on the computer toolset**

`configs` is an optional field of the `computer_toolset_20260801` computer toolset in the Claude API's beta Messages API. It holds sparse per-member overrides, keyed by member name, so it needs to list only the members being changed. A member's defaults apply wherever its key is absent. Omitting `configs`, setting it to null and setting it to `{}` are equivalent. Here only `zoom` is overridden:

```json
{
  "type": "computer_toolset_20260801",
  "configs": { "zoom": { "enabled": false } }
}
```